**Working alone with Claude in Slack, with memory and scheduled posts**

If you want to work alone with Claude in Slack and still have later threads build on what it learned earlier, use a channel of your own with Claude Tag. That carried-over knowledge is called channel memory, and work in a one-to-one DM sits outside it. Scheduled posts can land in the channel too, through Routines. The organization is billed for the usage instead of your seat, and Claude works with whichever connections an admin configured for the channel, not your personal claude.ai connectors.